An events planner just demonstrated her seating-chart process for Claude. She already taught Claude a similar process months ago and wonders whether she will end up with a duplicate.

After she clicks "Done" on a skill recording in Cowork in Claude for Mac (Pro, Max, Ultra, and Team plans), Claude starts a Cowork task, reviews the recording, and proposes a skill. The proposal takes one of two forms. A new skill is marked NEW on the proposal card, with "Save" to keep it and "Dismiss" to discard the proposal. If the recording overlaps a skill she already has, Claude proposes changes to that skill instead. The card then shows which skill the proposal is based on and offers "Update" or "Dismiss." To read the skill before deciding, she expands Content on the card.